# Design note: a support runbook for Claude Desktop on 3P

**Context.** Our help desk will support Claude Desktop on third-party (3P), meaning Claude Desktop running in third-party inference mode under a managed configuration. This note proposes how to organize the runbook.

**Decision 1: sort tickets by symptom.** Anthropic's troubleshooting guides for installation and setup cover six symptoms, and the runbook mirrors them. The grouping in the left column is our own.

| Group | Symptom |
| - | - |
| What the app displays | The claude.ai sign-in screen appears |
| What the app displays | A configuration error appears |
| Downloads | The workspace or Claude CLI fails to download |
| Security controls | Windows security policy blocks the workspace |
| Security controls | Endpoint security software blocks chats, tasks, and Code sessions |
| Updates | Claude keeps crashing after a new version is installed |

**Decision 2: keep the two security entries apart.** They differ in cause and in reach. The Windows policy entry concerns the workspace. The endpoint security entry is broader, because such software can stop chats, Code sessions, and tasks, where a task is work that Claude does with files and tools on the user's device. The intake form therefore asks which of these features fail and what endpoint security software the device runs.

**Decision 3: put planned changes in a separate chapter.** Replacing the standard package with the offline package on Windows is an administrator's scheduled job, not a symptom. Its checklist begins with backing up user data, and the replacement does not start until that backup is done.